Spawning a subagent in a Claude Managed Agents multiagent session (beta) returns immediately. The coordinator, meaning the agent that delegates the work, does not receive the subagent's findings as the result of the spawn. Instead, the subagent works in its own thread, and its report reaches the coordinator in a later turn.